After last week's install slipped, an engineer at an aquarium-supply wholesaler finds a three-day-old secret in the vault, labeled "setup", and wonders whether it still works and what it can do.

It is the setup token of a Claude Enterprise MCP tunnel. The stack's setup component uses it to add a certificate authority (CA) to the tunnel through the tunnel certificate API, which is in beta. Once the CA is added, the tunnel trusts the server certificate of the proxy, `mcp-proxy`.

A setup token lasts 1 day unless the Owner selected 7 days under **Expires in**, so with the default lifetime this one has expired. The Owner creates another under **Setup tokens** with **Create setup token** and copies it immediately, because it's shown once. It needs careful handling, since its holder can add or revoke a CA on the tunnel.